**Q: Can I put `cache_control` on a thinking block? If not, does that mean Claude's thinking never ends up in the prompt cache?**

You can't mark a thinking block (the content block holding the model's reasoning) directly with `cache_control`, but that doesn't keep it out of the cache. In Claude prompt caching, thinking blocks that appear in previous assistant turns can be cached together with the other content in the conversation.

That has a consequence for token accounting. Thinking blocks cached this way count as input tokens when they're read from the cache, so include them when you estimate usage for a multi-turn conversation. Put your breakpoint on a cacheable block, such as a text block, and leave the thinking block unmarked.